`default_config` applies to a whole toolset and each `configs` entry applies to a single tool, yet both take the same pair of booleans: `enabled` and `defer_loading`. They are objects on an `mcp_toolset`, which configures a remote Model Context Protocol (MCP) server's tools in the Claude Messages API's beta MCP connector.

```json
{
  "type": "mcp_toolset",
  "mcp_server_name": "example-mcp",
  "default_config": {"enabled": true, "defer_loading": false},
  "configs": {
    "specific_tool_name": {"enabled": true, "defer_loading": true}
  }
}
```

`enabled` controls whether a tool is on, and `defer_loading`, used with the tool search tool, keeps a description from being sent to the model initially.